Mei is learning Terraform by reading her team's Anthropic workspace configuration. She sees that one storage option asks for an ID, and she goes looking for the fields that the other two options need.

She won't find any. In the Anthropic Terraform provider's `anthropic_beta_workspace` resource, `inference_data_privacy` includes two storage attributes. `safeguards_storage` sets where the data that Anthropic's safeguards systems retain for the workspace goes, and `transcripts_storage` sets where copies of transcripts and cases (Anthropic's safety findings about those transcripts) go. Each offers `external`, `internal` and `none`, and for both attributes the schema lists no arguments under `internal` or `none`.

Only `external` carries an argument, `external_storage_id`, which names the External Storage that receives the data. `internal` means no External Storage: safeguards data goes to Anthropic's storage or, on a cloud provider's platform, to that provider's storage, while transcript copies are not made.